**An API-set pin holds back claude.ai saves**

An API-set pin is a served version last chosen through the Claude Enterprise Plugins API. Under it, a version an administrator saves in claude.ai is stored but stays unserved until someone chooses it, regardless of which version was newest beforehand. Two cautions apply. No field reveals where the pin was last set, and a pin set through the API before November 8, 2026, should be treated as set in claude.ai. A pipeline meant to determine what is served therefore sets the served version through the API on each run, even when that version is already served.